**Q: I remember the Anthropic Python SDK gaining a way to delete Admin API keys in December 2026. After upgrading I can't find it. Did I imagine it?**

You remembered correctly, but deletion was short-lived. Version 2.21.0 of the Anthropic Python SDK (2026-12-14) added reading, updating and deleting Admin API keys. It also added listing Admin API keys, filtering the API key list by type and principal, and a `key_type` field.

One week later, version 2.24.0 (2026-12-21) removed the endpoint that deletes Admin API keys. That removal named only the delete endpoint. Any code written against 2.21.0 through 2.23.0 that deletes Admin API keys depends on an endpoint that was taken out in 2.24.0.